Fans ask a sports trivia bot who won last night's match. The bot runs on Claude Sonnet 5 and has been given a web search tool, yet it frequently answers without searching. The developer considered running a search in application code before every message.

A prompt change is the lighter remedy. Claude Sonnet 5 can be told explicitly when its tools apply and how to use them properly. For an ignored web search tool, the instruction should clearly cover both the reason to search and the method:

```text
Scores and standings change daily, so search the web for any question about recent matches. Put the team names and the date in your query, then answer from the results.
```

Two settings also affect the outcome on Claude Sonnet 5. Disabling thinking makes tool calls less likely, while `high` or `xhigh` effort brings substantially more tool usage in agentic search.